Amara organizes a weekly online book club on a site her volunteer team built. She would like the page to show who is in the call and which attendee is the person at the keyboard, and the volunteer who handles bugs wants to know which release of the library is running.

The site uses the Zoom Video SDK UI Toolkit, whose information methods cover these questions. The ui-toolkit skill of the partner-built Zoom plugin in Anthropic's knowledge-work-plugins repository lists five of them. `getAllUser()` gets all participants, which suits the attendee display. `getCurrentUserInfo()` gets the current user. `getSessionInfo()` gets the session details. `version()` gets version info, which answers the volunteer's question.

The fifth, `getClient()`, gets the underlying Video SDK client. It exists as a route inward because the toolkit wraps the Video SDK internally.